**Q: Shared OTel collector, lots of services. How do I pick out only the Cowork events?**

Filter on the resource attribute `service.name`. Every OpenTelemetry event that Cowork exports has it set to `cowork`:

```
service.name = cowork
```

Resource attributes are the OTel attributes describing the source of an event, and Cowork attaches them to all of its events. Another one, `service.version`, holds the Claude app version. That value is handy because some event attributes depend on the version: Claude Desktop 3.1623.0 and later send `permission_mode` on tool decision events, for example. Cowork monitoring is available on Team and Enterprise plans, and events flow only after an admin configures the OTLP endpoint.